# Questions and answers: policy, permissions and safety defaults in the Claude Agent SDK for TypeScript

**Can an application that embeds the SDK supply policy-level settings?**
Yes, from version 0.2.118. `Options.managedSettings` passes policy-tier settings in memory to the Claude Code CLI that the SDK spawns.

**Do those settings outrank the ones an IT department manages?**
No. They are honored below IT-controlled managed sources.

**What happens when the sandbox is enabled and its dependencies are missing?**
Starting with 0.2.91, `query()` emits an error result and exits. Passing `enabled: true` in the `sandbox` option makes `failIfUnavailable` default to `true`:

```ts
const options = { sandbox: { enabled: true } };
```

Before that release, the run continued unsandboxed with no notice. An application that prefers graceful degradation sets `failIfUnavailable: false`.

**Can individual tools on an MCP server have their own permissions?**
For remote MCP (Model Context Protocol) servers, yes. Version 0.2.111 extended the `mcp_set_servers` control request so that http and sse entries can carry a `permission_policy` value per tool, and the session's allow/deny rules take on those values.

**Which release dealt with GHSA-5474-4w2j-mq4c?**
Version 0.2.101. It raised `@anthropic-ai/sdk` to `^0.81.0` and `@modelcontextprotocol/sdk` to `^1.29.0`, which resolved that advisory along with transitive hono advisories. Later releases touched the same packages again: 0.2.141 aligned `@anthropic-ai/sdk` to ^0.93.0, and 0.3.143 turned both into `peerDependencies`.